**The AI-native SDLC playbook: an overview**

The software development lifecycle, or SDLC, is the sequence of stages through which an organization takes software from a plan to production. Agentic coding solutions like Claude Code bring productivity gains to engineering teams, but many of those teams keep the approval gates, reviews, handoffs, and policies they had before. The unchanged process stalls the gains.

Claude Academy addresses this problem in a course named "The AI-native SDLC playbook." Its subject is how to bring Claude into each stage of an organization's lifecycle so that reviews and approvals can keep up with AI-written code. The scope is the whole lifecycle, with Claude taking part in every stage rather than in code writing alone.

The material comes from Anthropic's Applied AI team. The course walks through several of that team's best practices for integrating Claude across the SDLC, and those practices were inspired by working with customers. Their stated purpose is to accelerate development and to make processes run faster.

In format, the course consists of 14 lessons and takes 1.5 hours. It does not award a completion badge. Readers who prefer continuous text to separate lessons have another option, because the full playbook is also published on the Claude blog as a single page.